A retired teacher has read that websites can trick AI assistants, and he asks his daughter whether a browser helper could be fooled into doing damage.

Anthropic says the risk is real. Browser AI such as Claude in Chrome faces unique security risks like prompt injection attacks, in which hidden instructions on a page try to trick Claude into unintended actions, such as sharing bank information or deleting important files. Anthropic states that Claude in Chrome has built-in defenses tested against real attacks, but that they aren't foolproof: attack vectors constantly evolve, and Claude may hallucinate and take actions the user did not intend. Anthropic has shared its testing results, including possible attack scenarios, and strongly encourages reading about the risks before using the product.